Maren administers Claude Enterprise for a logistics company, and department heads keep sending her lists of apps they want Claude to reach: the shared drive, the wiki, the ticket tracker. She started approving them in the order the emails arrived, then stopped because she had no consistent rule.

The feature behind these requests is connectors. A connector gives Claude access to another application so that members can bring live work context into a conversation. Each one calls for two decisions: which groups get it, and at what depth, meaning read-only or read-write, chosen per tool. An Owner or Primary Owner sets the organization-wide availability and the group scoping.

Connector access is a judgment call about risk. Maren can sort her backlog by taking each connector in turn and asking which group's work needs write access every week.